Organizations with an existing Anthropic commitment can put it toward a financial services AI platform for research, diligence, and building deliverables. The purchase is made through the Claude Marketplace, where the product is listed as "Powered by Claude". That product is Hebbia, which is used by teams in banking, investing, and advisory.